A weather-alert writer runs in staging from a new container image. It stops with a credential error even though the rule ID, organization ID and identity token variables are all present. The environment also contains this line:

```bash
export ANTHROPIC_PROFILE="staging-profile"
```

That variable tells the Anthropic SDK to load a profile, a named configuration file at `<config_dir>/configs/<name>.json`, here `configs/staging-profile.json`. It takes precedence over the environment variables for Workload Identity Federation (WIF), the mechanism that exchanges an identity provider's JWT for a short-lived Claude API token. When the named profile is missing, the SDK reports an error instead of trying the next credential source, so the federation variables are never reached.

The new image lacks the file. The developer can either add `staging-profile.json` to the `configs` folder of the configuration directory, or unset `ANTHROPIC_PROFILE` so that the federation variables apply.